**Diagnosing a failed session fork in Python**

An empty session can't be forked, and neither can one whose cut-off message is absent from the transcript; both attempts end in `ValueError`. A malformed UUID, whether given for the session or for the cut-off message, triggers that same exception. A session that can't be located leads to `FileNotFoundError`. These failures come from `fork_session()` in the Python Agent SDK, where the two identifiers are the `session_id` and `up_to_message_id` arguments.

```python
from claude_agent_sdk import fork_session

fork_session(
    "550e8400-e29b-41d4-a716-446655440000",
    up_to_message_id="not-a-uuid",
)  # raises ValueError
```